To review which directory connectors an organization has blocked members from requesting, a caller of the Claude API sends `GET /v1/organizations/connector_request_blocks`, and the results begin with the block set most recently. Appending a `{directory_connector_id}` to that path fetches the block on a single connector. These records are Connector Request Blocks, and the beta Organization reference names the two calls List Connector Request Blocks and Get Connector Request Block.